Lena put a formatting script in her personal `~/.claude/settings.json`. Later a teammate committed the identical entry to the project's `.claude/settings.json`. She expected the script to run twice per edit in Claude Code, but it ran once. Then she enabled a plugin that carries the same entry, and a second run appeared.

Both results follow how Claude Code treats hook handlers, the commands, endpoints, tools, prompts or agents that run when a hook matches. Hook entries merge across settings levels, and the same handler defined in more than one settings file runs once. A plugin's or skill's copy of the same handler stays separate, so it isn't folded in with the settings-file copy.

She can leave the personal and project entries as they are. To end the double run, she keeps the handler in one kind of place, either the settings files or the plugin.